To travel from the Zoom Video SDK to a WPF window, a video frame crosses four layers. It leaves the native C++ SDK, `videosdk.dll`, in a callback as `YUVRawDataI420`. The C++/CLI wrapper `ZoomSDKManager`, which relies on `gcroot<T^>`, converts it from YUV to RGB. Next, the C# interop class `ZoomSDKInterop` turns the Bitmap into a BitmapSource. Finally the C# WPF layer, `MainWindow`, handles the BitmapSource using the Dispatcher. That chain is the WPF architecture laid out by the Zoom plugin's Video SDK Windows UI Integration Guide in Anthropic's knowledge-work-plugins GitHub repository.